**`BetaFallbackMessageIterationUsage`**

`BetaFallbackMessageIterationUsage` reports token usage for the fallback-model attempt of a server-side fallback request in the Claude beta Messages API. Server-side fallback is an opt-in retry on substitute models when the requested model declines for policy reasons. When a fallback hop's output is the returned message, the `usage.iterations` entry for the iteration that completed it carries this type in place of `message`. A declined hop produces `message` entries, and so do the serving hop's earlier tool-loop iterations.